# How to Start the material-contract-schedule Skill

These steps cover the opening of a run of material-contract-schedule, a skill in the corporate-legal plugin of Anthropic's claude-for-legal repository. The skill drafts the schedule of Material Contracts for a purchase agreement.

**1. Invoke the skill.** Type the command below, followed by either the path to the purchase agreement or the pasted text of its Material Contract definition.

```
/material-contract-schedule
```

The skill is also meant for requests such as "build the contracts schedule", "disclosure schedule", "schedule 3.X" or "material contracts list", and for drafting disclosure schedules.

**2. Settle the matter context.** The skill has Claude check `## Matter workspaces` in the practice-level CLAUDE.md. When `Enabled` is `✗`, which is the default for in-house users, practice-level context is used. When workspaces are enabled and no matter is active, you are asked to say `practice-level` or to run:

```
/corporate-legal:matter-workspace switch <slug>
```

**3. Know where the output lands.** With workspaces enabled, the active matter's `matter.md` supplies context and overrides, and outputs are written to `~/.claude/plugins/config/claude-for-legal/corporate-legal/matters/<matter-slug>/`. The skill forbids reading another matter's files unless `Cross-matter context` is `on`.

**4. Have the three inputs ready.** The skill loads the purchase agreement draft, for the "Material Contract" definition and the schedule format. It loads the materiality thresholds in `~/.claude/plugins/config/claude-for-legal/corporate-legal/CLAUDE.md`. It also loads contract-level findings from the diligence-issue-extraction skill. The CLAUDE.md thresholds may differ from the agreement's definition, and in that case the skill tells Claude to use the agreement's.